**The quality screen in idea-generation**

The quality screen of the idea-generation skill in anthropics/financial-services lists six criteria. A company should show consistent revenue growth over 5 or more years and margins that are stable or expanding. Return on equity (ROE) should be above 15%, debt/equity should be low, and free cash flow conversion should be high. Insiders should own more than 5% of the company.